**Why a C# desktop app needs a bridge to the Zoom Video SDK**

Because the Zoom Video SDK for Windows is native C++, a C# WinForms app requires a C++/CLI bridge to use it. That requirement produces three layers: the C# form code in `MainForm.cs`, the bridge, and the native library `videosdk.dll`. The bridge class is called `ZoomSDKManager`. This arrangement is the WinForms option described by the Zoom plugin's UI Integration Guide for Zoom Video SDK Windows, found in the GitHub repository anthropics/knowledge-work-plugins.